"Watch items" is a separate, forward-looking part of the status report that the gap-surfacer skill defines in Anthropic's regulatory-legal plugin (claude-for-legal repository). It holds tracker entries whose `gap_type` is `watch` or `comment-decision`. These cover pre-rule items such as ANPRs, NPRMs and RFIs, meaning rulemaking activity that precedes a final rule. The skill does not treat them as compliance gaps, and it lists them apart so that the overdue and due-soon bands contain only real compliance deadlines.